A general counsel notices that product managers at her software company have started avoiding the legal team, because a simple question tends to come back as a long essay. She wants quick answers that people will actually seek out.

The `is-this-a-problem` skill in the product-legal plugin of Anthropic's `claude-for-legal` repository sets its tone as "Fast, direct, helpful." Its reason is that the product manager is not asking for a lecture.

In practice this gives Claude two rules. If something is fine, Claude is to say "fine" and not list the seven things it checked. If something is not fine, Claude is to say what is not fine and what to do about it. The skill states its aim in one line addressed to Claude: "You are the lawyer people want to ask, not the one they route around."